# Decision guide: HMAC alone, or server identity as well?

A gateway that receives webhooks under the Model Context Protocol (MCP) Events extension (SEP-3415, created 2026-10-05, status Final) may see two kinds of signature.

**The baseline is the `v1,` HMAC.** HMAC is the only authentication mechanism the extension defines between the MCP server and the callback endpoint. Stripe, GitHub, Slack and Twilio authenticate their webhook deliveries the same way, and the server holds just one secret per subscription. An endpoint that does not enforce server identity ignores any `v1a,` signature.

**Check `v1a,` too when the sender matters.** A server MAY append an asymmetric ed25519 signature (Standard Webhooks `v1a,`) next to the HMAC on deliveries and on verification POSTs. Verify it if the gateway must know which server sent a delivery, enforce an allowlist of known servers, or stay protected after an HMAC secret leaks. The feature is optional, so not every server offers it.

**If you enforce identity, get the key correctly.**

- Find it on the server's Server Card, in the `signingKeys` member of `remotes[].extensionsInfo["io.modelcontextprotocol/events"].webhooks` on the remote entry for the MCP endpoint. It is a JWK set with `kty: "OKP"` and `crv: "Ed25519"`. Keys have a `kid`, and rotation publishes the new key beside the old. This location depends on ext-server-card#55, which adds the `extensionsInfo` map.
- Fetch the card from the origin used for the MCP connection. Keys from a card on another origin, or reached by a cross-origin redirect, MUST NOT be used.
- Never take a key from the challenge or delivery body. An attacker controls it, and accepting it would be trust-on-first-use.
- Do not use the OAuth `jwks_uri` (RFC 8414), which holds the authorization server's token-signing keys.